**Letting current sessions finish while refusing new ones**

An old agent configuration can be closed to new sessions while its existing sessions keep going. In the Claude Managed Agents beta the step is permanent, and it leaves the agent read-only, so confirm first that nothing will need to start a session from it or edit it again. The operation is archiving, written in Python as:

```python
archived = client.beta.agents.archive(agent.id)
```

The time it took effect comes back as `ArchivedAt` in C# and Go, `archivedAt` in Java and PHP, and `archived_at` in Python.